**Q: New to this. Does anything in Claude Ship actually change the code, or does it just leave comments for me to deal with?**

One agent does change code: PR Steward, which is in public beta on Team and Enterprise plans. It works on failing checks, merge conflicts, and review comments on a GitHub pull request, then pushes commits containing its fixes. The comments it handles can come from human reviewers or from review bots, including Claude Ship's own Code Review agent. A fix that PR Steward pushes can start another review, so a pull request may pass through review and fixes more than once. PR Steward is designed not to approve or merge pull requests.